**`package.json` rules in the npm lockfile form**

`package.json` has three rules to meet when a Claude plugin directory plugin from a Verified organization pins an MCP server's npm packages with a lockfile. The package is listed under `dependencies` at the exact version that `npx` runs, it appears under no other list, and the file has no `overrides` or `resolutions`.

```json
{
  "dependencies": {
    "<package>": "1.2.3"
  }
}
```

Naming your own `package.json` after the package doesn't count.